# Reference sheet: integrations, webhooks and directory cases in compliance activities

Three groups of activity types in the Compliance API describe how an organization deals with parties outside its own Claude setup. Each value below can be passed in `activity_types[]` to `GET /v1/compliance/activities`.

## Google Drive and GitHub integrations

For these types, "created" means enabled for the organization and "deleted" means disabled for it.

| Event | Google Drive | GitHub |
|---|---|---|
| Enabled | `claude_gdrive_integration_created` | `claude_github_integration_created` |
| Disabled | `claude_gdrive_integration_deleted` | `claude_github_integration_deleted` |
| Configuration updated | `claude_gdrive_integration_updated` | `claude_github_integration_updated` |

## Claude Code Security outbound webhooks

Webhooks use the same three verbs: `claude_code_security_webhook_created`, `claude_code_security_webhook_updated` and `claude_code_security_webhook_deleted`. A fourth type, `claude_code_security_webhook_secret_updated`, is recorded when the HMAC signing secret for a webhook is rotated. An engineer who wants to confirm a rotation should filter on that fourth type.

## Cases in the Claude directory

A case is something that a member of the organization opens in the Claude directory, such as a request for Verified status or an appeal of a directory decision. Opening one is recorded as `claude_directory_case_created`. A member's reply to one of the organization's open cases is recorded as `claude_directory_case_replied`.

## Example

This request, wrapped for reading, finds disabled integrations and rotated webhook secrets:

```
GET /v1/compliance/activities
  ?activity_types[]=claude_gdrive_integration_deleted
  &activity_types[]=claude_github_integration_deleted
  &activity_types[]=claude_code_security_webhook_secret_updated
```

The results belong to the authenticated tenant, which is the caller's parent organization or, for an organization with no parent, the organization itself.